**Decision guide: how Fountain chose a model for frontline hiring**

Fountain, a frontline workforce management platform, evaluated multiple AI models before making Claude the foundation of its AI-native strategy. Anthropic's case study records the considerations, set out here as four questions. The judgments are Fountain's own, and the case study does not name the Claude model version evaluated.

**1. What work needs automating?** Chief Product Officer Salim Jernite said Fountain wanted less manual effort in screening, onboarding and supporting high volumes of frontline workers. The targets were tasks too nuanced for rules-based systems, such as evaluating candidate fit, interpreting worker feedback and resolving support issues, with compliance and accuracy ensured throughout.

**2. Which model qualities count?** Fountain's team was particularly impressed by Claude's reliable reasoning and low hallucination rates, its naturally helpful tone, and its high context capacity for processing long hiring histories. Will Jensen, Senior Director of Strategic Projects, said: "Claude models stood out to us because they align with how we think about trustworthy AI in frontline work."

**3. Do the provider's values match?** The case study calls alignment on responsible AI deployment equally important. Jernite said Anthropic's values around alignment and trust closely match Fountain's own, which are "to provide human-centered AI, with built-in safeguards to protect against discriminatory hiring practices and ensure compliance."

**4. How did implementation go?** Jensen called it fast and straightforward. A working prototype was live within a couple of weeks, and production use followed shortly after. He added that "Claude's performance reduced the need for complex prompt engineering or fallback systems."